**After a reorg, our AWS account belongs under a different organization. Linking it there gives "This account is already linked somewhere else". Can I move it myself?**

A move goes through your account team or Anthropic support. Before you write to them, check whether another of your organizations holds the link, which is plausible after a reorganization.

Anthropic's Verification Portal shows this message because a cloud account can be linked in only one place at a time. That rule is also why repeating the attempt gets you nowhere: the existing link is still there on every retry. When you ask for the move, include your organization's name, the account's ID, and the exact message.